**Briefing: the UserTesting plugin in the Claude marketplace**

The Claude marketplace carries a plugin called UserTesting, offered with the tagline "Real customer insight in your AI workflow." Its listing describes a connection between UserTesting and an AI workflow. Once that connection is in place, a person can build tests, launch them, and access customer insights without leaving the tools they are already working in.

*Who it is for.* The listing names four groups: designers, product managers, marketers, and researchers. It says the plugin was built for people in those roles who need real customer understanding "at AI speed." That phrase is the listing's own description of the audience's need.

*How it is used.* Interaction happens through natural language in an AI chat interface. According to the listing, a user can ask for three kinds of work this way:

1. generating a test plan,
2. configuring and launching a test,
3. retrieving the results.

*What this means in practice.* A product manager, one of the roles the listing names, could begin in the chat by describing what a test should cover and asking for a plan. The same person could then have the test configured and launched, and later ask for the results, all from that chat interface. The listing presents this as staying inside one's existing tools, and its tagline frames the outcome as bringing customer insight into the AI workflow.